**One flow, one eval**

"One flow, one eval" is the scoping rule for evals of a Claude application. Each flow in the application gets its own eval, meaning its own input examples, a way to run the app on them, and a way to grade the outputs. An application with six flows therefore needs six evals. When a user asks for an eval of one flow, the work is to build that eval and stop.